**Worked example: a 2L sets up the law-student plugin**

Suppose a second-year student installs the law-student plugin from Anthropic's claude-for-legal repository, runs `/law-student:cold-start-interview` and chooses the full setup. The steps below follow what the cold-start-interview skill instructs Claude to do.

**Choosing a role.** Claude offers three options: a currently enrolled law student (1L, 2L, 3L or LLM), a recent graduate studying for the bar, or someone else studying law for a non-academic reason such as self-study, a career change or adjacent-field work. She picks the first. Because role shapes the framing of every skill, she will get study planning first, whereas a bar-prep user would jump directly into drilling.

**Hearing the honor-code reminder.** This reminder is gated on role, and students and recent graduates receive it once. Claude tells her to check her school's honor code and her professor's AI policy before using the plugin on anything graded. The skill's explanation is that most schools separate study tools, which are fine, from assistance on exams or graded papers, which is often restricted or prohibited. Drilling, outlining, IRAC practice and exam forecasting are what the plugin is for, and producing work to hand in is not. The advice ends: "When in doubt, ask."

**Uploading an outline.** She shares one from an earlier class. Under the skill's "templates-first" approach, Claude reads it and adopts its format without asking her to explain how she organizes outlines.

**Counting materials.** By the end she has shared three outlines, two old exams, a graded essay and a syllabus, seven documents in all. The target is ten to twenty, so her practice profile (the configuration the interview writes) is flagged `LIMITED DATA`. Her skills still run, with thinner outputs since they draw patterns from less of her work. Papers she has written would also count toward the total.